Gareth builds an internal dashboard of code-review results. He wants a column showing how hard each review worked, and he has been filling it from a value that arrives alongside the findings. One day it says "high" for a review he configured differently.

That value is the `level` field of the Claude Code `ReportFindings` tool, which reports review findings as a structured list and requires Claude Code v2.1.196 or later. The TypeScript Agent SDK types it like this:

```typescript
level?: "low" | "medium" | "high" | "xhigh" | "max";
```

The field holds the effort level that Claude reports for the review. Claude Code doesn't compare it with the level the review really ran at, so a mismatch is possible. It is also optional and may be missing. Gareth should label the column as reported effort and not use it as proof of the setting in force.